Printing the manifest version of a specific plugin upload takes one call in the Python SDK for the Claude Enterprise Plugins API. The argument order matters: the version comes first and unnamed, while the plugin's ID travels as `plugin_id=`. Swapping the version ID for `"latest"` fetches whatever the plugin's `latest_version_id` identifies at request time. The call, made with an Enterprise Admin API key scoped to `read:plugins`, is `client.organization.plugins.versions.retrieve`.

```python
import anthropic

client = anthropic.Anthropic()

version = client.organization.plugins.versions.retrieve(
    "pluginver_01Km7tL4pR9xF5sU2zV3jP6q",
    plugin_id="plugin_01Hq3vX8kZcN2mB7pR4tY9wL",
)

print(version.id, version.manifest_version)
```